# Recipe: answering a batch of browser calls in TypeScript

**Use when:** you run the beta browser toolset from the Anthropic TypeScript SDK without the tool runner, and Claude's response contains one or more calls for your driver.

**You need:** `browser`, your driver instance, and `calls`, the turn's `tool_use` blocks for that driver in their original order.

```typescript
const NOT_EXECUTED = "Not executed: an earlier action in this turn failed.";

const results: Anthropic.Beta.BetaToolResultBlockParam[] = [];
let failed = false;
for (const call of calls) {
  if (failed) {
    results.push({
      type: "tool_result",
      tool_use_id: call.id,
      toolset_name: call.toolset_name,
      content: NOT_EXECUTED,
      is_error: true
    });
    continue;
  }
  const result = await browser.toolResult(call);
  failed = result.is_error === true;
  results.push(result);
}
```

**Method**

1. Declare `failed` afresh for each turn, starting at `false`.
2. Await one call before touching the next, and read `is_error` on the block that comes back. Python does this with `failed = bool(result.get("is_error"))` after `browser.tool_result(call)`.
3. Keep the failed call's own result, since it carries the error that Claude reads.
4. From then on, leave `browser.toolResult` alone. Assemble each remaining answer by hand from `type`, `tool_use_id`, `toolset_name`, `content` and `is_error`, copying `call.id` and `call.toolset_name` from the call, and move on with `continue`.

**No substitutions**

A skipped call's answer needs `is_error: true`, that call's `toolset_name`, and the `NOT_EXECUTED` sentence word for word, because the browser use tool prescribes the text. Holding the sentence in a constant keeps it from drifting.

**Yield:** one result per call. If `navigate`, `left_click` and `screenshot` arrive together and `navigate` fails, the driver is asked once and the other two answers are written by the loop.